A 404 response to an attempt to delete a Plugin installation setting can mean that there was nothing to delete. The target, whether the whole organization or one RBAC Group, must hold a setting of its own. If a Plugin is simply inheriting the default from its marketplace, no `organization` setting exists for it. This is how the Claude API's Remove Plugin Installation Setting endpoint, part of the Plugins API for Claude Enterprise organizations, treats a target without its own setting.